Six months ago, someone on a real-estate listing generator copied a table of Claude model limits into a constants file. Nobody is sure the numbers are still right, and the code uses them to decide how many property notes to send at once.

A copied table is a cached snapshot. When current values matter, the better place to look is the Claude Models API, which returns live capability data for each model. It reports the context window (how many input tokens fit), the maximum output tokens, and feature support such as thinking, vision, effort and structured outputs.

With the Python SDK, where `client` is the SDK client, the constants can be replaced by a lookup:

```python
m = client.models.retrieve("claude-opus-4-8")
m.max_input_tokens   # context window
m.max_tokens         # max output tokens
```

Feature support is found under `m.capabilities`, which can be `None` and should be checked first.